# Incident review: the "Linked" badge that promised too much

**Summary.** A contract-drafting product uses Linked billing, the beta Claude Platform OAuth feature that charges Claude API requests to a customer's own Claude organization. A new customer linked successfully, and the product displayed "Billing ready." Every request marked for that customer was then refused.

**Cause.** The customer's organization is billed through a cloud marketplace. Linked billing works only for organizations that pay Anthropic directly for API usage, with prepaid credits or invoiced billing. Marketplace billing through AWS, Google Cloud, or Azure doesn't qualify.

**Why linking didn't catch it.** The two ineligible groups fail at different points:

- An organization with only a Claude subscription, and no Claude API access of its own, can't link an app at all.
- A marketplace-billed organization is turned away either at linking or on each request billed to it.

The team had treated a finished link as proof of eligibility. For a marketplace-billed organization, it proves nothing about billing.

**Why the customer waited for help.** They looked in their Claude Console and found no route to the product's team. Anthropic gives linked customers only the approval page and the Linked platforms page there. Everything else about the app, including the Claude usage billed to the customer, is supported by the app's operator.

**Actions.**

1. Ask customers how their organization pays Anthropic before offering the link.
2. Change the badge from "Billing ready" to "Linked."
3. Show the support contact beside the link button and in refusal messages.
4. Serve this customer with requests that the product pays for, by setting `bill_to` to `self` in `billing_policy` or omitting `billing_policy`. This fallback is unavailable to organizations that Anthropic has limited to billing customers.